**Decision Guide: Linking Claude Billing in ClickHouse Cloud**

Claude usage arises in ClickHouse Cloud because Claude powers ClickHouse Agents, the built-in feature for querying and exploring ClickHouse data through conversation, with no SQL or orchestration logic for the user to write. ClickHouse Cloud supports linked billing, an arrangement in which Anthropic bills the customer for that Claude usage. Linked billing is in beta. These questions show whether and how it applies to you.

**Does Anthropic bill your Claude Platform organization directly?**
This is the condition for linking. If Anthropic does bill the organization directly, you can link it in ClickHouse Cloud, and Anthropic then bills you for the Claude usage that takes place there.

**Do you have an existing Anthropic commitment?**
If so, you can use that commitment for the Claude usage in ClickHouse Cloud. The other available option is to pay as you go.

**Are you planning to pay with credits?**
Some credits can't be used with linked billing, so do not assume that every credit you hold will apply.

**Do you expect linking to cover your ClickHouse Cloud subscription?**
It does not. Any subscription that ClickHouse Cloud charges is billed separately. After linking, Anthropic's bill covers the Claude usage, and ClickHouse Cloud subscription charges remain apart from it.